**What a session leaves behind on Amazon Bedrock or Agent Platform**

Self-hosted environments, in public beta on Team and Enterprise plans, run Claude Code cloud sessions on your own infrastructure through a runner process that you deploy. A runner can be configured so that its sessions call the model through Amazon Bedrock or Google Cloud's Agent Platform (formerly Vertex AI) instead of the Anthropic API. Several things that normally arrive from claude.ai then stop arriving.

The first is policy. Server-managed settings don't reach these sessions, and neither do the organization policies that an Owner sets in Claude Code admin settings. Because Claude Code never receives them, it doesn't enforce them inside the session. Any rule your team depends on belongs in the managed settings file of the runner image.

The second is personal customization. A developer may have skills or plugins enabled for their claude.ai account, but a session on either provider doesn't download them.

The third is file exchange, which is cut in both directions. A file that a developer attaches to the session in claude.ai, the mobile app or the desktop app never reaches it. Claude also can't return files with the `SendUserFile` tool. Input files should be placed in the repository or on the runner.

One more difference applies to a single provider: web search isn't available when model requests go to Amazon Bedrock.

These differences matter across a whole fleet, since sessions are routed to an environment and not to a particular runner. A requeued or resumed session can land on a different runner, so configure every runner in the environment the same way, including its managed settings file.